Monitors appear in the names of three tools in one Claude marketplace plugin, which are `create_monitor`, `get_monitor_history` and `list_monitors`. The same list holds `describe_capabilities`, `export_dataset` and `log_change`. All of them belong to OpenRush, a plugin that connects to Claude and whose listing names rank tracking, keyword research, gap analysis and site audits as its areas of work.